`mcp_servers` and `tools` each hold one half of the GitHub MCP setup in a Python call to `client.beta.agents.create` for Claude Managed Agents. `mcp_servers` declares the MCP (Model Context Protocol) server with its type, name and URL. `tools` adds an `mcp_toolset` entry whose `mcp_server_name` repeats that name, `github`. No credential appears in either entry.

```python
agent = client.beta.agents.create(
    name="GitHub Agent",
    model="claude-opus-5-6",
    mcp_servers=[{
        "type": "url",
        "name": "github",
        "url": "https://api.githubcopilot.com/mcp/",
    }],
    tools=[
        {"type": "mcp_toolset", "mcp_server_name": "github"},
    ],
)
```